**No attorney has seen my draft yet, and I'm not one. Am I right that the brief-section-drafter skill gives me something to take to a lawyer?**

Yes. For a non-lawyer who hasn't had an attorney review the draft before filing, the skill in the litigation-legal plugin of Anthropic's claude-for-legal repository has Claude generate a 1-page summary to bring to one. It covers the section drafted, how that section ties to the case theory, and the authorities relied on. It also lists the unresolved `[VERIFY]`, `[UNCERTAIN]` and `[CITE NEEDED]` markers, which flag unconfirmed facts, unconfirmed law and missing cites. The summary then sets out what could go wrong (a factual misstatement, an unsupported citation, an argument outside the theory) and what to ask the attorney before filing.